Hana wants a say before anything leaves her machine, and she's choosing between forbidding pushes and being asked about them. Claude Code permission rules offer both, and they affect `/ship` differently from the watch, Claude's ongoing pull request work after `/ship`'s review or `/steward`.

With a deny rule such as `Bash(git push *)`, `/ship` leaves its commit and push steps to her, and no watch starts.

A rule that asks on `Bash(git push *)` or `Bash(git *)` is looser at the start: `/ship` can still commit and push without showing that prompt. During a watch the ask rule does apply, including in auto mode, and when the rule prompts her, the watch waits for her answer. An ask rule therefore covers Claude's pushes during the watch, while the deny rule is what keeps `/ship`'s first push in her hands.